**Q: How does the Claude Code Telegram plugin identify people for access control, and where do I read up on groups?**

It identifies them by numeric Telegram user IDs. You can get your own ID from @userinfobot on Telegram. One other quick-reference point from the plugin's README concerns the `ackReaction` setting, which accepts only emoji from Telegram's fixed whitelist.

For groups and the remaining details, read the plugin's ACCESS.md file. It covers direct-message (DM) policies, groups, mention detection, delivery config, skill commands and the schema of `access.json`. The README's quick setup describes only the default pairing flow for a single-user DM bot, and it points to ACCESS.md for groups and multi-user setups.